**When a sandboxed command can't write to a home folder**

On macOS, Linux and WSL, a command running in the Claude Code sandbox may be unable to write to certain sensitive folders in the home directory. Version 2.1.326, released November 16, 2026, removed that write access by default. For some of the affected folders, though not all, access can be granted again from user settings or managed settings through `sandbox.filesystem.allowWrite`.